A junior analyst at a boutique advisory firm has a client whose owners want to sell their company. She has folders of scattered company information and needs to turn them into one long document that prospective buyers can read before bidding.

That document is a Confidential Information Memorandum (CIM), and the cim-builder skill is written to produce one. The skill belongs to the Investment Banking plugin in Anthropic's anthropics/financial-services GitHub repository. It structures and drafts a CIM for sell-side M&A processes, meaning deals where the adviser works for the seller. It organizes company information into a professional, investor-ready document with consistent formatting and narrative flow.

She can load the plugin with this command:

```bash
claude --plugin-dir /path/to/investment-banking
```

The plugin also offers a command for drafting a CIM, `/cim [company]`, where she puts the client's name in place of `[company]`.